**`background: false` in Claude Code skills**

`background: false` makes Claude Code wait for the result of a forked skill, one that runs in a subagent through `context: fork`.

```yaml
context: fork
background: false
```

Claude Code also waits in cases like these:

- With the `-p` flag or the Agent SDK.
- When `CLAUDE_CODE_DISABLE_BACKGROUND_TASKS` is set to `1`, which also turns off other background task features.
- When an earlier invocation of the same forked skill is still running.
- When a session-scoped scheduled task fires with the skill as its prompt.